**Q: What sort of job is Claude Managed Agents meant for? Examples would help.**

In announcing Claude Managed Agents for Amazon Bedrock at AWS re:Invent, Anthropic described Claude Managed Agents as ideal for long-running complex work that spans many systems. It offered three hypothetical examples:

- A manufacturer could build an agent to move a decades-old system to a modern language while its engineers review the changes.
- A financial services firm could use an agent to test controls ahead of an audit and report what needs fixing.
- Software companies could build agents into their own products for their customers, such as a project management tool where an agent drafts a campaign brief from a project's tasks and files and then returns it for review.